A loop over a Bedrock stream sees only event types known to the SDK once the project runs on version 1.x of the `anthropic` Python package. Unknown types, which earlier 0.x releases passed through, are now dropped rather than yielded. In practice the effect is narrow, as a single frame is known to fall in this category: `amazon-bedrock-invocationMetrics`.